**The payment step inside `issue_refund` (Python)**

The payment code in an `issue_refund` tool for a Claude API agent runs after the approval lookup and has two duties. It pays each refund only once, and it reads the amount and the payee from the application's own record of the refund. The refund's ID is the only input that Claude provides.

```python
approved_refunds: set[str] = set()  # filled by your approval system


def issue_refund(refund_id: str) -> dict[str, str]:
    if refund_id not in approved_refunds:
        return {
            "status": "failed",
            "content": f"Refund {refund_id} has no approval on record. Nothing was paid.",
        }
    # Your payment code goes here. Pay each refund only once.
    # Take the amount and the payee from your own record of the refund.
    return {"status": "completed", "content": f"Refund {refund_id} is paid."}
```